Lucía, a QA lead, has already added a `/tally` command to Claude Code through a plugin named `first-mod`. What she lacks is the part that prints a reply when someone types it.

Her plugin is a Claude Code mod, meaning it has event handlers called hooks, and mods need v2.1.287 or later. A `command.run` hook answers a slash command. It returns an object whose `text` is printed in the transcript, and it never calls `next`, the function that would pass the event onward. The filter `{ command: 'tally' }` limits it to `/tally`. With `calls` as the mod's counter variable:

```javascript
on('command.run', { command: 'tally' }, async () => {
  return { text: 'Claude has made ' + calls + ' tool calls since this mod loaded' }
})
```

Lucía leaves the plugin's name out of the string, because Claude Code puts it in front: `first-mod: Claude has made 2 tool calls since this mod loaded`.